**Not using Okta? OIDC compliance is what counts**

A company whose developers authenticate through something other than Okta does not need to switch vendors to put a sign-in gateway in front of Claude Code. The condition is that its identity provider complies with OpenID Connect (OIDC). A provider that meets that standard can handle developer sign-in for Claude apps gateway. Okta shows up in the gateway's AWS example deployment as the illustrative choice for the identity provider role.